**Find the label, confirm it, then answer**

A father asks an app how much of an over-the-counter product to give his child, and states the child's age and weight. The app runs Claude Fable 5.2 and has web search turned on. Before replying, Claude searches for that product's label and compares it with an official copy such as the one on DailyMed. The developer pays for this in search charges, and the reply takes longer. Claude Opus 5.6 follows the same lookup-and-confirm sequence for medicine that wasn't prescribed. The behavior comes from the medication dosing block, which Anthropic supplies for each model's system prompt.